Whether an agentic coding tool can cope with the complexity of real-world legacy systems depends on a set of critical capabilities that an organization must evaluate before adopting it for modernization work. Five are named: how deeply the tool understands a codebase, how well it works with existing tools, how flexibly it can be deployed, whether it is secure by design, and what advanced features it has. This list comes from Anthropic's Code Modernization Playbook.